**After re-approving a customer who has a refresh token, do I keep the old `connection_id`? I'm fuzzy on the whole sequence.**

Replace it. Relinking a Linked billing customer (Claude Platform OAuth, beta) whose connection has a refresh token yields a new `connection_id` and new OAuth tokens. First agree on a time with an Admin or Billing member of their organization, because billing through the connection stops from the unlink until the new code exchange succeeds. Then:

1. Unlink the customer if their user profile shows **Linked**.
2. Send them to approve with the existing user profile and the same scope as before, which includes `offline_access`.
3. Save the new `connection_id` and tokens over the earlier values.

The profile returns to **Linked** when this is done.